**`anthropic_external_key`: attachment, deletion, and the `removed` block**

`anthropic_external_key` is the Anthropic Terraform provider's organization resource for an encryption key configuration. Three rules govern its end of life. Attaching the key to a workspace works in one direction only. `terraform destroy` deletes the configuration solely while no workspace uses the key, and archived workspaces count as users. To make Terraform stop managing the key, replace destruction with a `removed` block that contains `lifecycle { destroy = false }`.